The owner of a small real estate agency spends most of the day away from his desk. Before he tries building dashboards with Claude, he wants to know whether his plan includes it, whether it works on his phone, and what he has to set up first.

Anthropic's Claude changelog covers each point for Claude Data, the generally available version of Claude Dashboards. It is on all paid Claude plans. It runs on web, desktop, and mobile, so his phone is covered along with the office computer. The one stated requirement is a data connector, such as a warehouse or CRM. If the agency is on a paid plan, he still needs such a connector in place before he can use Claude Data.